**`stop_details.recommended_model` in beta Messages API refusals**

`recommended_model` is a string-or-null field in the `stop_details` of a refusal from Claude's beta Messages API (`POST /v1/messages`). It is the server's suggested retry target and names the fallback model that the caller can retry directly. The field is populated when a fallback attempt could not be made, either because the fallback model's rate limit was exhausted or because that model was overloaded. In all other cases it is null.